**Self-test: which Claude API prompt-cache tiers survive each change?**

A Claude API prompt renders as `tools`, then `system`, then `messages`, and the prompt cache has one tier for each. A change discards the tier it belongs to plus those that come after it. For each edit between two otherwise identical requests, name the tiers that remain cached.

1. The application sorts its tool list in a new order.
2. A router sends the request to a different model.
3. One sentence of the system prompt is reworded.
4. The `speed` setting changes.
5. Citations are switched on.
6. `tool_choice` takes a different value.
7. An image is added.
8. `effort` is changed at the top level of the request.

**Answers**

*1 and 2: none.* Adding, removing or reordering tool definitions wipes all three tiers, as does a model switch. These are the only two changes that force a complete rebuild on every model.

*3, 4 and 5: tools only.* New system prompt content, a different `speed`, and a citations or web-search toggle all leave the tools tier usable while the system and messages tiers are lost.

*6 and 7: tools and system.* `tool_choice`, images and message content affect the messages tier alone. An application can therefore set `tool_choice` differently on each request and keep its cached tools and system prompt.

*8: it depends on the model.* A `thinking` or `effort` change costs the messages tier in every case. Where a model renders the thinking configuration ahead of tools and system, those two tiers go as well. The safe practice is to fix both settings for each route instead of adjusting them request by request.